Reviewing a pull request for a physical therapy app that summarizes patient sessions as JSON, an engineer notices that the code builds a new schema per patient. It fixes the patient's record number as a `const` value and uses the patient's name as a property name.

That design needs to change. Structured outputs on the Claude API, which make responses follow a JSON schema, are HIPAA eligible, but protected health information (PHI) must stay out of schema definitions. The rule covers property names, `enum` values, `const` values and `pattern` regular expressions. The API compiles each schema into a grammar and caches it separately from message content, and that cached copy lacks the PHI protections that prompts and responses receive.

The corrected schema has generic fields such as `patient_name` and `record_number` as plain strings. The actual values travel only in the prompt and the response, where HIPAA safeguards protect them.